# Worked example: three Claude Code support tickets

**Ticket 1.** A developer upgraded from the Pro plan on claude.ai this morning, but an open CLI session reports `Claude Opus is not available with the Claude Pro plan`.

That message means the plan doesn't include the chosen model. Here the session's stored token still describes the plan held at sign-in, so the developer runs `/logout` followed by `/login`. Had the Claude Desktop app been running the session, the message would have said `sign out and sign in again`. Without an upgrade, the answer would be to pick an included model through `/model`, checking claude.com/pricing for each plan's models.

**Ticket 2.** A `claude -p` command in auto mode, where Claude Code evaluates the safety of actions, fails with `API Error: 400 Auto mode needs a newer version of Claude Code`.

The API returns this when the version is under its accepted minimum or when the request lacks auto mode's server-side check. The first move is to update and rerun the command; an interactive user would restart Claude Code. This machine is already on v2.1.345 and sends requests through a gateway, so the gateway is the next suspect: on that version or later, it may be removing the check.

**Ticket 3.** An engineer sees `Claude Code ... is older than the minimum version required by your organization's policy`, runs `claude update`, and gets the error again.

This is an earlier wording of the organization-wide message that now reads like `Claude Code 2.1.285 or later is required for your organization`, and an update is needed before continuing. The engineer is on the stable release channel, where `claude update` stops at the newest stable release, which can be below the minimum. They move to the latest channel and update again. If managed settings pin the channel or version, an admin has to change that.